Data exfiltration, system compromise and privilege escalation all become possible when users cannot see what is being executed on their machines. One-click setup of a local Model Context Protocol (MCP) server can produce that situation, and the client may also run commands embedded in the configuration with no review or consent step at all. The two problems are called lack of visibility and silent command execution, and they are named as attack vectors in SEP-1024, the proposal created on 2025-07-22.